**Does an `org_external_key_validated` event mean our CMEK key passed its check?**

Not by itself. The `org_external_key_validated` activity in Anthropic's Compliance API feed (`GET /v1/compliance/activities`) records that a CMEK external key config was validated against the customer's KMS, and a failed check is reported under this same activity type. The outcome is in `validation_result`, which reports how the encrypt/decrypt roundtrip went. It takes one of three values: `"success"`, `"failure"` or `"unspecified"`.

If you want an alert on a key config that failed validation, filter the feed with `activity_types[]=org_external_key_validated`, check for a `validation_result` of `"failure"`, and use `external_key_id` to find which config was tested.